# Questions and Answers About MCP Tools

**What is a tool in the Model Context Protocol (MCP)?**
A tool is a function that Claude can call. It is one of three core primitives of an MCP server, alongside resources (data fetched by the app) and prompts (predefined workflows triggered by users).

**Who decides when a tool runs?**
Claude does. Tools are model-controlled, which means that the model chooses when to call them. The results are then used directly by Claude to accomplish its task.

**When should a developer build one?**
A tool is the right choice when the goal is to give Claude additional capabilities. Take this request: "Calculate the square root of 3 using JavaScript." Claude automatically decides to use a JavaScript execution tool and can then provide an accurate answer.

**Where can I see tools in everyday use?**
Claude's official chat interface shows the pattern. Whenever you ask Claude there to perform a calculation or execute code, Claude automatically picks up an available tool such as JavaScript execution in order to return accurate results.

**How do tools differ from the other two primitives?**
Each primitive serves its own part of the application ecosystem:

- Tools serve the model.
- Resources serve your app.
- Prompts serve your users.

**How can I tell that a planned feature is a tool?**
Ask who will decide to invoke it and who will use the output. If Claude makes the call and Claude works with the result, the feature fits the description of a tool.